**Several components, one Claude client in Java**

In an application where a summarizer, a classifier and a chat feature all call the Claude API, each component might be tempted to build its own client. That would multiply connection pools and thread pools, since every Anthropic Java SDK client holds its own, and sharing them between requests is more efficient. Build a single client and hand it to all three. If one component briefly needs a different configuration, it can keep using the existing pools by calling `withOptions()`.